Last year a training coordinator at a public works agency watched part of her Claude for government funding lapse unspent. She now keeps a wall calendar of guessed deadlines so that she can schedule document-heavy projects in time.

The **Billing** page in the organization admin portal gives the real date. When credits on the billing account, the pool that funds the organization, expire within 30 days, an **Expiring next** line under the balance shows how much expires next and the last day it can be used, for example "$5,000.00 expires on Mar 31, 2027". That day is in UTC, so she should convert it to local time when planning final work. The balance is shown only when the organization uses self-managed seat tiers and manages the account or is its only organization.